**So a deprecated MCP feature disappears the moment its twelve months run out, right?**

That is a misreading. Nothing in the Model Context Protocol (MCP) specification is removed automatically when the minimum deprecation window ends. The window, normally twelve months or more, only sets the feature's earliest removal, which is the first specification revision released as Current on or after the window elapses. From then on Core Maintainers may remove the feature when preparing a release, but they need not, and it may remain Deprecated indefinitely. The guidance for implementers does not loosen because of this: new implementations should not adopt a Deprecated feature, and existing ones should migrate before the earliest removal date.